**Claude Tag `reply_mode`: channels that can't store it**

`reply_mode` is the Claude Tag setting that controls how Claude takes part in a Slack channel, with types such as `automatic` and `mention_only`. In the Claude Tag API, which is in beta and limited to Claude Enterprise organizations, some channels can't store any reply mode. That group can include a channel stored under the ID of a Slack Enterprise Grid. Such a channel keeps whichever mode people choose for it in Slack.